# Code review: an `env` block in Claude Code project settings

A teammate proposed this `env` block for a project's Claude Code `settings.json`:

```json
{
  "env": {
    "CLAUDE_CODE_CONNECT_TIMEOUT_MS": "30000",
    "CLAUDE_CODE_CONFIG_LOCK_WAIT_MS": "2000",
    "CLAUDE_CODE_DISABLE_ACCOUNT_DIALOG": "1",
    "CLAUDE_CODE_DEBUG_LOGS_DIR": "~/claude-debug.txt"
  }
}
```

**`CLAUDE_CODE_CONNECT_TIMEOUT_MS`: delete it.** Version 2.1.186 removed this variable, leaving it a no-op. It used to time the connect, TLS, and response-header phase of a streaming API request separately. The replacement is `API_TIMEOUT_MS`, and `CLAUDE_STREAM_FIRST_BYTE_TIMEOUT_MS` is the variable for a streaming request's response-header phase.

**`CLAUDE_CODE_CONFIG_LOCK_WAIT_MS`: two seconds accomplishes nothing.** The value is how many milliseconds `claude mcp add`, or another command adding or removing a `user` or `local` scope MCP server, keeps trying for the lock on `~/.claude.json` before failing. Left unset, the wait is about 10 to 20 seconds, and shorter values change nothing. The variable also needs v2.1.318 or later.

**`CLAUDE_CODE_DISABLE_ACCOUNT_DIALOG`: wrong file.** Claude Code ignores this one in project and local settings. Where it does apply, on v2.1.337 or later, `1` turns off the "This session belongs to another account" dialog. Anyone setting it should know that continuing a session begun under another account or organization hands its history, including the contents of files Claude read, to the current account.

**`CLAUDE_CODE_DEBUG_LOGS_DIR`: two problems.** No shell processes values in a settings file, so `~` stays as typed and the path must be absolute. The variable also only overrides the debug log file path, whose default is `~/.claude/debug/<session-id>.txt`. Debug mode still has to be enabled with `--debug`, `/debug`, or the `DEBUG` environment variable. The `--debug-file` flag covers both steps at once.